**`(retry 1)` and `attempt 2 (stalled)` in `/workflows`**

`(retry 1)` after an agent's name in the Claude Code `/workflows` view, together with `attempt 2 (stalled)` in its detail, marks an agent that has been restarted. In a dynamic workflow, a script orchestrating many subagents, an agent whose output stops arriving for long enough starts over from the same prompt. The restart is automatic and needs nothing from you. Any files the stalled attempt already changed stay changed.